Fatima keeps a hand-typed list of tool definitions in her Python support bot. Whenever a colleague adds a tool to the team's separate tool server, her list falls out of date and Claude never hears about the new one.

Since that server speaks the Model Context Protocol (MCP), her bot can ask it what is available. She adds a `list_tools()` method to her custom MCP client class, the wrapper around the Client Session from the MCP Python SDK:

```python
async def list_tools(self) -> list[types.Tool]:
    result = await self.session().list_tools()
    return result.tools
```

Here `self.session()` gives access to the session, which is the connection to the MCP server. The method awaits the session's built-in `list_tools()` function and returns the `tools` attribute of the result, a list of `types.Tool`, not the whole result object. Fatima's bot sends those tools to Claude along with the user's question.